**I want an array of resource IDs for a Claude Managed Agents session. Any trap in mapping `id` over the list in Ruby?**

One: memory stores. The entries of `client.beta.sessions.resources.list(session.id).data` don't all have an `id`, and the memory store entry is the kind without one. Filter on `type` before touching `id`:

```ruby
listed = client.beta.sessions.resources.list(session.id)
ids = listed.data
  .reject { |entry| entry.type == :memory_store }
  .map { |entry| entry.id }
```

Compare with the Symbol `:memory_store`. In Ruby a Symbol never equals a String, so testing against `"memory_store"` would let those entries slip through your filter. Attached files, by contrast, carry resource IDs such as `"sesrsc_01ABC..."`. The listing call is in the Ruby SDK's beta namespace and takes the session ID as its argument.